Priya administers Keycloak for a furniture retailer whose self-hosted Claude Managed Agents deployment keeps gaining agents. She is writing a runbook and wants to know what she does once and what she repeats, and whether to adjust other settings along the way.

When Keycloak accepts the workload authorization grants that the deployment signs, the work divides into two parts. The realm for the retailer's MCP server is set up a single time. After that, Priya adds the MCP server's scopes and the deployment's agents. The scope steps come around again for every new scope, and the agent steps for every new agent.

Her runbook should also cover the settings that the setup never touches. Any Keycloak default that the setup steps don't change is to be kept as it is.